**Phrases that call for a DPA review**

When a user says "customer sent their DPA", asks "is this DPA okay", writes "review this DPA" or "check this data processing addendum", or simply attaches a Data Processing Agreement, the skill meant to handle the request in Anthropic's privacy-legal plugin (repository anthropics/claude-for-legal) is `dpa-review`. Its description names those situations as the times to use it. The document may arrive as a file, a Drive link or pasted text, and the skill can be run directly by command:

```
/privacy-legal:dpa-review customer-dpa.pdf
```